A script that downloads a skill version with `GET /v1/skills/{skill_id}/versions/{version}/content` can't be relied on everywhere that Agent Skills (packaged instructions and resources for Claude) are offered. One platform has stable availability for Skills yet lacks support for that download endpoint, and it further restricts Skills to deployments hosted on Anthropic. The platform with both of these exceptions is Microsoft Foundry.